Discoverable and Professional open the Marketplace Success list in `marketplace-considerations.md`, the marketplace guidance of the plugin-dev plugin's command-development skill. The guidance counts a Claude Code slash command as discoverable when it has three things: a clear name, a good description and searchable keywords. It counts the command as professional when its presentation is polished and its branding is consistent.